Ten turns into a tutoring session built on the Claude API, the application moves from lesson mode to quiz mode and has to tell the model. The top-level `system` field should stay as it is. Where both the model and the platform support it (Claude Sonnet 5 does not), the app adds a new entry to the end of `messages[]`:

```json
{"role": "system", "content": "Quiz mode enabled."}
```

That JSON entry is a mid-conversation system message. It serves equally for refreshed context or for state the application injects at run time.